Between client visits, Adaeze, a real estate agent, wants to hear what landed in her inbox and what her afternoon holds without squinting at a screen.

Claude's voice mode, where she speaks and Claude answers aloud, can use tools she has connected, such as Gmail, Google Calendar, Google Docs, and Slack. She can ask it to catch her up on email, check her calendar before a meeting, or summarize a thread, all within the conversation. These tools behave as they do in text chat and follow her plan's rules. The Free plan permits one connected tool, so having both Gmail and Google Calendar connected takes a paid plan, which can connect more. Two caveats apply: some results can't be shown on screen in voice mode, and using several tools at once can add a short delay.